**Briefing for teams that receive escalations**

*Audience: engineers, product managers and leaders whose support colleagues use the customer-escalation skill.*

**What the skill is.** The customer-escalation skill belongs to the customer-support plugin in Anthropic's GitHub repository anthropics/knowledge-work-plugins. Its job is to package a support issue as a structured escalation brief for engineering, product, or leadership. The work behind each brief includes gathering context, structuring reproduction steps, assessing business impact, and identifying the right escalation target.

**Why a brief reached a particular team.** The skill directs each escalation to one of five targets. These are L2 Support, meaning the senior or technical support tier, along with Engineering, Product, Security, and Leadership.

**What appears at the top.** The template begins with a one-line summary. Below it are the severity, which is Critical, High or Medium, then the target team, the person or team reporting, and the date.

**What appears in the body.** Readers will find the sections in this order: Impact, Issue Description, What's Been Tried, Reproduction Steps, Customer Communication, What's Needed, and Supporting Context. The Issue Description is meant to be short, at 3-5 sentences.

**What to expect when the issue is a bug.** The template lays out reproduction steps, the actions that trigger the fault, as a numbered list. Three labelled lines come after the list: `Expected:` gives the result that should occur, `Actual:` gives the result that does occur, and `Environment:` gives details of the setup. The template marks this part as included only if applicable, so a brief about something other than a bug may not contain it.